A law-school library on Claude Enterprise used to learn about typos in its monthly report config quickly: the job crashed and emailed the systems librarian. Since the migration, the job finishes cleanly, but one model's section is blank.

The legacy Claude Enterprise reports reject an unrecognized name in `models[]` with a 400 error. The Usage and Cost Analytics API (beta; `/v1/organizations/analytics/usage` and `/v1/organizations/analytics/cost`) accepts the request, and the unrecognized name matches nothing. A misspelling therefore looks the same as a model that nobody used. To catch it, the librarian can run the same date range without the `models[]` filter and with `group_by[]=model`, then compare the configured names against the values that come back. Error handling that waits for a 400 on a bad model name will no longer fire.